The events API is how you preserve a session's events before deleting that session in Claude Managed Agents (beta): use it to copy the events to your own logs. Files need a separate step, because those the session produced are deleted with it, so download the ones you want first. Deletion has one status restriction: a `running` session cannot be deleted.